Kai, a cybersecurity company whose platform uses Claude for analysis, processed 2.5 million Software Composition Analysis (SCA) findings for one Global 1000 company, according to the Kai case study on claude.com. The findings came from 5,000 container images and were handled in under an hour. Kai eliminated 99.5% as false positives, and the true findings were auto-remediated. The triage work that Kai absorbed saved roughly 3 million engineering and security hours annually.